# How to move a Claude Agent SDK agent from Docker to Modal

These steps follow the Claude Cookbook recipe "Hosting your agent" (published May 22, 2026), which hosts a Python research agent built on the Claude Agent SDK. Tier 1 of the recipe is Docker Compose on your own machine, and tier 2 is Modal, a managed serverless host. Paths are relative to the folder that contains `hosting/`.

**1. Shut down the Docker tier.** This stops and removes the agent container along with its network. Return to the starting folder afterwards.

```bash
cd hosting/docker && docker compose down
```

**2. Install and set up Modal once.** Use a terminal, because `modal setup` opens a browser and can't run from a notebook cell.

```bash
pip install modal
modal setup
```

**3. Store the API key.** The secret is named `anthropic`, and Modal injects it as `ANTHROPIC_API_KEY`.

```bash
modal secret create anthropic ANTHROPIC_API_KEY="$(grep ANTHROPIC_API_KEY hosting/.env | cut -d= -f2)"
```

**4. Deploy.** The script prints a sandbox ID, a URL and a bearer token. Save the last two as `MODAL_URL` and `MODAL_TOKEN`. The URL is public and only the token gates it, so don't share both.

```bash
python hosting/modal/modal_app.py
```

**5. Send a prompt.**

```bash
curl -N -s -X POST "$MODAL_URL/sessions/demo-1/messages" \
-H "Authorization: Bearer $MODAL_TOKEN" \
-H 'Content-Type: application/json' \
-d '{"prompt":"Give me a one-sentence summary of the Claude Agent SDK."}'
```

The reply arrives as a stream of `event: message` events that carry SDK messages, and `event: done` marks the end.

**6. Clean up.** Modal scales the sandbox to zero while nothing calls it. When you are finished, run the teardown script so idle resources aren't billed. It terminates the sandbox and deletes the `research-agent-sessions` volume.

```bash
python hosting/modal/teardown.py
```